An operations engineer named Rafael wants his Linux bot to present a status board that his code renders, as if it were sharing a screen. He had already set up custom microphone audio and video as fields on the session context, so he searches there for a matching share field.

Custom share takes a different route. In the Zoom Video SDK for Linux, as the Zoom plugin in anthropics/knowledge-work-plugins describes it, `virtualAudioMic`, `externalVideoSource` and `virtualAudioSpeaker` are session-context fields, while a custom share source is passed to the share helper with `startSharingExternalSource`:

```cpp
IZoomVideoSDKShareHelper* share = sdk->getShareHelper();
IZoomVideoSDKShareSource* source = new MyShareSource();
share->startSharingExternalSource(source);
```

Here `sdk` is the `IZoomVideoSDK*`, and `MyShareSource` is Rafael's own class that supplies the board. In one line the call reads `getShareHelper()->startSharingExternalSource(source)`.